**Q: The resource list from an MCP server came back with `"nextCursor": "eyJwYWdlIjogM30="`. That looks like base64. Should I decode it to get the page number?**

Leave it as it is. In the Model Context Protocol 2026-07-28 schema, `nextCursor` on a `resources/list` result is an opaque token, so its contents aren't meant to be interpreted by the client. It represents the pagination position after the last result the server returned.

The field is optional, and its presence is the useful signal: when `nextCursor` appears, more results may be available. The wording is "may", so a cursor does not guarantee that further resources exist beyond that position.